People who open a shared Claude chat can read the conversation and Claude's final output, but they can't see the raw data that a connected tool returned along the way. That rule covers chats using MCP integrations, where MCP stands for Model Context Protocol. Data retrieved through MCP tool calls is kept private and hidden from the shared snapshot, while anything in the final chat output is visible to viewers.